An IT administrator at a logistics company keeps a spreadsheet of every permission set that colleagues can hold in the company's Claude organization. She updates it by hand, and it is always a little out of date. She would rather have a script pull the current list.

The Claude API has an endpoint for this, List RBAC Roles, which belongs to the beta organization API. RBAC stands for role-based access control, and an RBAC Role is a named role in the organization. The call is a plain GET request:

```
GET /v1/organizations/rbac_roles
```

It returns the RBAC Roles in the organization. One condition decides whether she can use it: the RBAC Roles API is available to Claude Enterprise organizations only. Her company is a Claude Enterprise organization, so her script can replace the spreadsheet.